**Comparing the two examples in skill-creator's workflows.md**

The skill-creator skill in Anthropic's anthropics/financial-services repository, part of its financial-analysis plugin, gives one example each of a sequential workflow and a conditional workflow. Both are written as numbered Markdown lists, but the numbers mean different things.

In the sequential example, which is an overview of filling a PDF form for a SKILL.md, the numbers are an order of execution. Claude analyzes the form (run `analyze_form.py`), creates a field mapping (edit `fields.json`), validates the mapping (run `validate_fields.py`), fills the form (run `fill_form.py`) and verifies the output (run `verify_output.py`). All five steps are part of the process, and each names its script or file in parentheses.

In the conditional example, the first number is a choice. Step 1 determines the modification type: "Creating new content?" sends Claude to the "Creation workflow", while "Editing existing content?" sends it to the "Editing workflow". Items 2 and 3 are those two workflows, each listed separately below the decision with `[steps]` as a placeholder for its contents. They are alternatives selected by step 1.

| | Sequential example | Conditional example |
|---|---|---|
| Task | Filling a PDF form | Creating or editing content |
| Numbered items | Five steps | One decision and two branches |
| Suited to | Complex tasks | Tasks with branching logic |

The conditional form exists, in the reference's words, to "guide Claude through decision points", which is its advice for any task whose logic branches.